**Where did the road trip planner example for Claude Managed Agents go? The cookbook folder only has a README now.**

It moved to a different GitHub repository. The example used to sit in anthropics/claude-cookbooks under `managed_agents/roadtrip_planner`. It now lives in anthropics/claude-quickstarts, the Claude Quickstarts repo, at `managed-agents/roadtrip-planner`:

https://github.com/anthropics/claude-quickstarts/tree/main/managed-agents/roadtrip-planner

The README in the old cookbook folder is titled "Road trip planner has moved" and links to that location. Claude Managed Agents, the product that the example is built on, is Anthropic's hosted runtime for stateful, tool-using agents.